**Telling the agent where its memories are**

*Cloud sessions found their memory folder without help. After self-hosting Claude Managed Agents, I assume I have to pick a directory and write it into the prompt myself?*

You do neither. When your self-hosted worker (beta) claims a work item whose session has memory stores attached, it downloads each store to that store's `mount_path`, spelled `mountPath` in Java and PHP and `MountPath` in C# and Go. This is the same directory under `/mnt/memory/` that a cloud session would use, and the session's system prompt already describes it to the agent.

A store named "User Preferences", for instance, lands at `/mnt/memory/user-preferences/`. Leave that directory for the worker to create, because it fails the work item if anything already exists at the path.